# The lifetime of a pull request watch in Claude Code

After `/ship` reviews a change, or when you type `/steward` on an open pull request, Claude continues to work on that pull request from your session. Claude Code calls this a watch, and Claude's messages call its work on the pull request a check-in. When a watch ends, a line that starts `Stopped watching` states the reason.

The watch belongs to the process that runs it. Closing the terminal ends that process, and `claude --continue` restores the conversation without the watch. The reason reads `a watch doesn't carry over when a session is resumed`.

Commands inside a live process can end it too. `/clear`, `/resume`, and `/branch` can take you elsewhere, which yields `you moved to another session`. Starting a `/loop` yields `another loop took its place`, worded `its check-ins were replaced` before v2.1.331. A second `/ship` or `/steward` yields `your new command took over this session`.

Interruptions count as cancellation. `Esc` or `Ctrl+C`, pressed at the prompt or while Claude is working, ends the watch, and so does stopping the task in `/tasks`. The line then says `the watch was cancelled`, or `its check-in was cancelled` before v2.1.331. One exception matters in daily use: an `Esc` that closes the `/tasks` list leaves the watch running.

A watch that nobody interrupts still has a limit. Once about seven days have passed, it stops with `the watch reached its time limit`.

Events on the host can also end it. On GitHub, if you can't push to the repository that the pull request goes to and another person comments or reviews, a running watch ends, and no new one can start. `/ship` can still review the change in that case.